**Access request ticket, with the platform team's answers**

*Request.* "Our team is building an assistant for end customers and wants each customer's traffic attributed through a Claude Platform user profile (a `uprof_` ID). Four questions follow."

**Which role lets us create and manage profiles?**
That depends on who holds the credential. A person qualifies as developer, admin, owner, or primary owner of the organization. For a service account, developer or admin is enough, and the role may be granted on the organization or on the workspace. We will issue a service account with developer on your workspace and a token with the `workspace:developer` scope.

**The assistant runs on the Claude Agent SDK. Can it use my claude.ai login?**
No. It needs a credential from the organization in which the profiles were created. Add `anthropic-user-profile-id` as a custom header, which is also the method for Claude Code. The header's value holds for the whole process, so launch one process for each end customer instead of sharing one. If you move to Amazon Bedrock, this method is replaced by contacting the Anthropic account team.

**Would Claude Managed Agents be simpler?**
Not for attribution. Its sessions ignore the header, leaving their usage tied to no end customer. Talk to the account team before serving end customers that way.

**A sister team will send these IDs to a Microsoft Foundry deployment hosted on Anthropic. Is anything else needed?**
Yes. The organization holding their Foundry resource must be linked to the organization that created the profiles. Until that link exists, the ID check can fail, and their requests would come back as `400` errors of type `invalid_request_error`.